**Q: I switched my Claude Agent SDK app to streaming input because I wanted Claude's reply to appear bit by bit as it's written. That's what streaming input does, right?**

No, the name refers to the other direction. In the Claude Agent SDK, streaming input is about the messages your application sends to Claude: it keeps a session open so you can send several of them, attach images, or interrupt a response.

Displaying Claude's reply while it is being generated is a separate topic, which the Agent SDK documentation covers under the title "Stream responses in real-time". One way to keep the two apart is to ask what is flowing. If it is your messages going into the session, that is streaming input. If it is Claude's answer coming out progressively, you need the guidance on streaming responses.